Before estimating a database migration, Farah wants Claude Code to look around a large repository and tell her what would be affected. Her habit is to open every request with "don't change anything yet", and she would prefer a setting to a reminder.

Claude Code's `plan` permission mode is best for exploring a codebase before changing it. She starts it like this:

```bash
claude --permission-mode plan
```

In `plan` mode, two kinds of action run without asking her. The first is reads. The second is commands that the auto mode classifier reviews and approves; the classifier is a model that reviews actions in place of the user. File edits aren't among the things this mode runs unprompted. When Farah is ready for the migration itself, she can change the running session's permission mode, using Shift+Tab in the CLI.